Six financial analysis tasks are covered by a single plugin in the Claude marketplace: discounted cash flow valuation (`dcf`), trading comparables analysis (`comps`), an industry comp sheet in Excel (`comp-sheet`), a look at capital deployment (`capital-allocation`), bull/bear/base case scenarios (`bull-bear`) and a multi-tab Excel financial model (`build-model`). These six skills make up the included list of the Daloopa plugin for Claude.